**Q: Adding verification steps to my Claude agent is extra work. What do I actually get for it?**

Four things improve when Claude can inspect its environment, that is, observe the results of its actions:

- **Better progress tracking:** Claude can gauge how near it is to finishing the task.
- **Error handling:** unexpected results can be spotted and corrected.
- **Quality assurance:** the output can be verified before the task is considered complete.
- **Adaptive behavior:** Claude can change its approach based on what it observes.

All four depend on Claude being able to see outcomes. Without that feedback it executes commands blindly, and with it the agent can understand and adapt to the environment it is working in.